# Pre-launch checklist for a worker image

Use this list when building the machine or image that will run a self-hosted sandbox worker. These are the prebuilt workers, namely the `ant` CLI worker and the SDK helpers, that serve a `self_hosted` environment in Claude Managed Agents. The feature is in beta on both the Claude API and Claude Platform on AWS, under the beta header `managed-agents-2026-04-01`.

**Operating system and shell.** Every worker needs Linux or macOS with Bash located at exactly `/bin/bash`. The worker's `bash` tool executes that path directly and never searches `PATH`, so a Bash installed in another directory does not satisfy the requirement. A Mac provides the system Bash 3.2 at that location.

**Extra binaries, by SDK language.**

| Worker | What to install |
| --- | --- |
| TypeScript SDK | Node.js 22 or later, plus `unzip` and `tar` on the `PATH` |
| Python SDK | Nothing further |
| Go SDK | Nothing further |

Python and Go extract archives with their standard libraries. Memory stores bring additional host requirements of their own.

**Working directory.** The CLI flag `--workdir` chooses where skills are downloaded and where tools read and write files. Left unset, it is `.`, the current directory. Whichever directory you choose has to exist before the worker starts, so create it first.

**Log format.** The CLI writes `text` logs unless told otherwise. Choose `--log-format json` for structured log ingestion.

A launch script for a Linux host running the CLI worker, with `ANTHROPIC_ENVIRONMENT_ID` and `ANTHROPIC_ENVIRONMENT_KEY` already set, could be:

```bash
test -x /bin/bash || exit 1
mkdir -p /workspace
ant beta:worker poll --workdir /workspace --log-format json
```